Section 2 of the claude-tag-plugins Individual Contributor License Agreement v2.2 is the Grant of Copyright License. Subject to the agreement's terms, the Contributor grants Anthropic and recipients of software distributed by Anthropic a perpetual, worldwide, non-exclusive, no-charge, royalty-free, irrevocable copyright license. It permits them to reproduce, prepare derivative works of, publicly display, publicly perform, sublicense, and distribute the Contributions and such derivative works.